**What `is_virtual` doesn't count as a stored setting**

In Claude Tag's `ccr_agent_updated` Activity Feed event, `is_virtual` in `updated_fields` means that no setting was stored and no Bundle attached on the Slack channel or workspace before your API request. Two values are ignored for this purpose. One is the starting model of a code channel, which is a channel started from another channel. The other is a reply mode that a person chose in Slack, even when a read returns it. The Claude Tag API is in beta and available to Claude Enterprise organizations only.